The owner of a crossword-publishing app sees that a puzzle-checking agent finished slightly above the spending figure set for it, and asks whether the limit is broken. On Claude Managed Agents (beta), this is how a session budget works. The cap is measured at public list prices, and when it is reached, the session and each of its threads pause. Requests already in progress can complete, and their tool calls still run, so total spend can pass the cap.

The developer should treat the figure as the point where pausing begins and leave some room beneath any amount that must not be exceeded. The budget also does not limit what the agent does before the cap. If the agent must be kept from overwriting published puzzles, that protection comes from its enabled tools and their permission policies, not from the spending figure.